An animation studio's render queue occasionally holds the same scene twice. Producers start renders by asking Claude in claude.ai, which calls a slow tool on the studio's private server. Whenever a call is cut off midway and the producer asks again, the tool queues a second copy.

The studio reaches that Model Context Protocol (MCP) server through a Claude Enterprise MCP tunnel, and calls through a tunnel can be interrupted. The recommended practice is to make long-running tools safe to repeat, so that running one again after an interruption does no harm. The tunnel's published limits for MCP servers cover interrupted calls.

The change goes in the studio's own tool code. One approach is for the tool to check whether that scene and version is already queued or rendering, and to report the existing job when it is.